**Claude Agent SDK option names in Python and TypeScript**

`allowed_tools`, `permission_mode` and `system_prompt` are the Python spellings of three Claude Agent SDK options. They pre-approve tools, set the permission mode (how much human oversight you want) and supply a custom system prompt. Python uses snake_case for these names, while the TypeScript SDK writes the same options in camelCase.

| Python | TypeScript |
| - | - |
| `allowed_tools` | `allowedTools` |
| `permission_mode` | `permissionMode` |
| `system_prompt` | `systemPrompt` |

```python
options = ClaudeAgentOptions(
    allowed_tools=["Read", "Glob"], permission_mode="acceptEdits"
)
```